With the namespace, Secrets, and `cma-server-values.yaml` in place, one Helm command brings up the self-hosted Claude Managed Agents server on Kubernetes. Keep the recovery rule in mind before running it: a release whose first `helm install` failed needs `helm uninstall` ahead of the next try. The command is `helm install cma-server kubernetes/server/chart --namespace cma-server -f cma-server-values.yaml --wait`, run from the top directory of the extracted release archive, where the chart is found at `kubernetes/server/chart`.